Halfway through long sessions, a Japanese-language coding tutor built on Claude Opus 5.6 receives pasted English error logs from students. The developer put "answer in Japanese" in the first user message only and is unsure which language later replies will follow.

Claude infers its response language from the conversation. A production application should not depend on that inference and should state the target language explicitly. The most reliable place for the instruction is the system prompt, because it keeps the instruction stable across every turn of a conversation.

In the Messages API, the developer moves the line into the `system` parameter, worded for example as `Always respond in Japanese, regardless of the language the user writes in.` The instruction then applies to the first turn and to the thirtieth, including turns that consist mostly of English logs.